**Q: Homebrew shows both `claude-code` and `claude-code@latest`. What's the difference, and which one should I pick?**

The two casks, Homebrew's installable packages for Claude Code, follow different release channels. `claude-code` tracks the stable channel, which typically runs about a week behind and skips releases with major regressions. `claude-code@latest` tracks the latest channel and receives new versions as soon as they ship.

Choose `claude-code` if avoiding releases with major regressions matters more to you than being about a week behind. Choose `claude-code@latest` if you want each version right when it's released. Neither cask updates itself, because Homebrew installations of Claude Code do not auto-update. Run `brew upgrade claude-code` or `brew upgrade claude-code@latest`, matching the cask you installed.